Mei, a site reliability engineer, asks Claude about a Datadog alert and gets this message back: "I hit an authentication error and couldn't finish this turn". She concludes that the Datadog credential has stopped working and asks her admin to replace it.

That message points somewhere else in Claude Tag. Claude posts it when its own request fails an authentication check. A failing credential for a connected service such as Datadog looks different, because it surfaces as a tool error inside Claude's reply.

The form of the error therefore tells Mei's admin where to look. For the message she received, the place to go is the entry of the same name on the Troubleshoot Claude Tag setup page. Had Claude replied with a tool error from Datadog in its answer, the service's credential would have been the thing to examine.